**Architecture decision record: send `diagnostics` on all conversation turns**

*Status.* Accepted.

*Context.* Our assistant relies on prompt caching, and we want the reason for a cache miss available whenever one occurs. Cache diagnostics compares consecutive requests and reports where they diverged. It is stable on the Claude API and on Claude Models on Google Cloud (Anthropic managed). These models support it:

- Haiku: claude-haiku-4-5-20251001, claude-haiku-5-5
- Sonnet: claude-sonnet-4-6, claude-sonnet-5, claude-sonnet-5-5, claude-sonnet-5-6
- Opus: claude-opus-4-5-20251101, claude-opus-4-6, claude-opus-4-7, claude-opus-4-8, claude-opus-5, claude-opus-5-5, claude-opus-5-6
- Mythos: claude-mythos-preview, claude-mythos-5, claude-mythos-5-1, claude-mythos-5-2
- Fable: claude-fable-5, claude-fable-5-1, claude-fable-5-2

We run claude-sonnet-5-6 on the Claude API, which is covered.

*Option rejected.* We considered adding the `diagnostics` object only after noticing a miss. This cannot work, since the object is the opt-in and the API stores no fingerprint (the record used for comparison) for a request that lacks it. The turn before the miss would have left nothing behind.

*Decision.* Every request in a conversation includes the `diagnostics` object.

*Consequences.* Each request now produces a stored fingerprint. Its contents are limited to cryptographic hashes and token-count estimates, with no raw prompt text. The API holds it for a limited time so that the next request can be compared, scopes it to our organization and workspace, and puts it to no other use. The feature's zero data retention (ZDR) eligibility is listed as "qualified". Prompts and Claude's outputs are not stored, the fingerprint is retained briefly, and restrictions apply to Covered Models.